**Q: `inference_geo_required`. I never set anything like that on my Claude API calls. Fix?**

That omission is half of the cause. The Messages API (`POST /v1/messages`) returns `inference_geo_required` with HTTP status 400 when two conditions hold together: the request sets no `inference_geo`, and its workspace has no default inference geo that the request can use.

Removing either condition resolves it. You can set `inference_geo` on the request itself, or you can set the workspace's default inference geo so that requests without the field have one to use. Note the wording of the second condition: what counts is a default that this particular request can use.